**Q: What kinds of engineering work did Datadog hand to Claude Code? Mostly small fixes?**

Small fixes were only one of four categories that claude.com's July 2026 article on Datadog listed:

- **Targeted changes:** dozens of bug fixes, performance optimizations, and bridges to existing services.
- **Large refactors:** for example, reworking a custom protobuf parser.
- **Replacing large parts:** new sharding algorithms and autoscaling redesigns.
- **Building entire systems:** replacing MongoDB with Postgres, BYOC control planes, and ingestion pipelines from scratch.

As work flowed across these categories, Datadog saw it get harder along two axes. It became more complex to generate, and it became more ambiguous to verify.